Helping students, faculty, and other users get off to a successful start is part of rolling out Claude for Education at a university. Along with setting up a support channel, administrators can pass along a ready-made resource from the Claude Help Center. The article Anthropic suggests sharing is titled "FAQs on using Claude for Education at your university".